**Python and TypeScript shop. Which tool runner helpers should we audit so nothing executes from a turn that broke its schema?**

Two features shared by both SDKs can run tool calls from a turn that ends in `schema_enforcement_failed`, the stop reason that models later than Claude 5.5 can return when output doesn't match your schema.

The first is `generate_tool_call_response()` in Python, `generateToolResponse()` in TypeScript. It runs the turn's tool calls, so call it only when the stop reason is `tool_use`.

The second is `run_tools_eagerly` in Python, `runToolsEagerly` in TypeScript. With it on, a complete call can execute before the turn has stopped. Keep it off for any tool with side effects.

In TypeScript, also avoid adding the failed turn as the last message. The Claude SDK tool runner is in beta.